**Q: About to delete our old SSO connection in Claude so we can hook up the new provider. Anything I should flip off beforehand?**

Yes. Check two settings, "Require SSO for Claude" and "Require SSO for Console", and turn off whichever is on before you delete the single sign-on (SSO) connection. If you leave them on, people can be blocked from signing in until the change takes effect.

This matters because deleting the connection can't be undone and signs out everyone with an email address on your verified domains. Those users can then sign in to the Claude or Claude Console organization via email link until Require SSO is turned back on. Turn it on again after you have tested the connection to the new identity provider.